**Why a pinned agent produced an unpinned session**

A session in Claude Managed Agents can end up following the workspace's default geography even though its agent is pinned to `"us"`. This happens when the session was created with its own `model` object that did not repeat the pin. Such an object replaces the agent's `model` as a whole, so a missing key means no pin for that session. Repeating the value keeps the pin in force:

```json
{"id": "claude-opus-5-6", "effort": "high", "inference_geo": "us"}
```

The mechanism is the per-session `model` override, and the key to repeat is `inference_geo`.